**Extracting a list such as all medications**

A user who asks for "all medications" from a clinical note, or for any similar list, is asking for more than a single value. The approach is to pull the list out as free text, build a schema with per-item fields from what came back, and run the extraction again. Anthropic's clinical-note-extract skill (anthropics/healthcare) sets out this sequence alongside its schema rule that each field corresponds to one value.